**`/logout` and `claude auth logout` in Claude Code 2.1.326**

`/logout` and `claude auth logout` are Claude Code's sign-out commands. In the terminal, version 2.1.326 (November 16, 2026) improved both so that they retried revoking the login. When the server gave no confirmation of the revocation, the commands told the user where the login could be revoked.

```
/logout
claude auth logout
```